A workspace administrator gave Claude access to the billing gateway for the whole workspace. It works everywhere except the finance channel, where someone once added the gateway's host to the list of permitted sites. There, requests arrive without a token.

In Claude Tag, the gateway is a federated connection and that list item is an allowed domain entry, which attaches no credential. Agent Proxy, which handles Claude's outgoing requests, uses the domain entry instead of the connection for the requests the entry allows in two cases. One is a narrower scope, such as an entry on the channel when the connection applies to the workspace, as here. The other is the same scope with the domain entry added first. When comparing scopes, a bundle that reaches the channel through a channel rule counts as applied at the channel. Removing the finance channel's entry fixes it.